**Attributing spend per developer at your own proxy (Claude apps gateway)**

A Claude apps gateway can send inference to a proxy you operate: keep `provider: anthropic` on the upstream entry in `gateway.yaml` and set its `base_url` to the proxy rather than to the Anthropic API. To break spend down by developer, the proxy has to learn who sent each request. Passing that identity along is off by default and is available on gateways running Claude Code v2.1.233 or later. The switch that turns it on is `forward_user_identity: true`, placed on that same upstream.